**Q: Ran a test call on our ZDR org with a feature I wasn't sure about, and Claude answered normally. Good enough to call it BAA-covered?**

No. That test can't answer the question. A zero data retention (ZDR) arrangement doesn't block a Claude API request that uses a feature outside your Business Associate Agreement (BAA), so an uncovered feature can return a normal response.

The web fetch tool is such a feature. It's rated "Yes" for ZDR and "No" for HIPAA, and a ZDR arrangement lets it through even though it isn't covered. To learn whether protected health information (PHI) may pass through a feature, check your signed BAA, the HIPAA Implementation Guide at trust.anthropic.com/resources and the feature eligibility tables.